An acquisitions analyst at a small real estate investment firm has a Monday meeting about an apartment building that just came on the market. The broker sent a bundle of files: a tenant-by-tenant rent list, an operating statement, a sales brochure, the existing loan and several leases. She wants Claude's help deciding whether the deal deserves a closer look.

CREparser Deal Review, a plugin in the Claude marketplace, is built for this kind of bundle. It reviews commercial real estate deal documents, namely rent rolls, T12s (operating statements), offering memoranda, loans and leases. Its stated purposes are screening and due diligence, so it covers both her first pass and the deeper review that follows if the firm proceeds. She adds it with the Add to Claude button on the plugin's marketplace page.